**When thinking and tool calls make up most of the bill**

A Claude API workload that spends mainly on thinking and tool calls, and scores above its quality bar with room to spare, can trade capability for savings. Each step down should be a single notch, verified on the eval. Moving to a lower model tier is the last step, with effort re-swept afterward. Before it, look for a newer model within the current tier, and before either, reduce `effort`.